Before building anything, an IT administrator at a trade association has to decide what permissions two small tools should request from Zoom. One tool only shows upcoming online events on a staff dashboard. The other sets up new events, edits them and cancels them.

These permissions are called scopes, and the Zoom plugin's REST API webinars reference, in the anthropics/knowledge-work-plugins repository, names two required scopes for the webinar endpoints. `webinar:read` allows viewing webinars. `webinar:write` allows creating, updating and deleting webinars.

The dashboard tool only views webinars, for example through `GET /webinars/{webinarId}`, so `webinar:read` is the scope that matches it. The management tool calls `POST /users/{userId}/webinars`, `PATCH /webinars/{webinarId}` and `DELETE /webinars/{webinarId}`, which create, update and delete, so it needs `webinar:write`.